**New to Claude Sonnet 5.5. I run it without up-front thinking and want to show progress notes in my app. What extra option do I turn on?**

None. Running without up-front thinking means your request sends this:

```text
thinking: {"type": "between_tools"}
```

In that mode, the progress-update `thinking` blocks that Claude Sonnet 5.5 returns between tool calls already hold a summary of each note. Your client only has to render every `thinking` block that has text.

Leave `display` out of the request (`display_` in Ruby, `Display` in C# and Go). With `between_tools`, any `thinking` field other than `type` returns a 400 error. The `display` setting is how adaptive thinking exposes the summaries, and `between_tools` doesn't need it.